A game studio writes its multiplayer backend in Rust and wants Claude to look up match statistics for players. A teammate remembers a helper from a Go project that ran functions whenever Claude asked and kept the conversation going, and assumes the same thing is one import away.

That helper is the tool runner, a beta feature of the Python, TypeScript, C#, Go, Java, PHP and Ruby SDKs. The Rust SDK does not include one. In Rust the studio writes the manual loop, taking on the work the runner would otherwise do: check whether Claude's message requests a tool, run the matching function, send the result back to Claude, keep the conversation state, and repeat until Claude returns a message without a tool use.